**Q: I put RULE-017 in a test that's currently skipped, and I mentioned it in my notes as well. That should count as tested?**

It does not. In the code-modernization plugin's `modernize-verify` command for Claude Code, a business rule counts as tested only when a test that ran and passed backs it. That happens in one of two ways. Either the rule id, written as `RULE-017` or `rule017`, is in the name of a passing test or of its class, or a test file names it on a line not marked skipped or pending and that file's class passed.

A rule named only by a skipped, pending or failing test is "named, not run". A rule named only in the notes is "claimed". Neither status counts as tested.